Carlos coaches a youth football team and plans drills aloud with Claude on his Android phone. At home in the quiet this goes smoothly. On the touchline, with parents chatting to him, he only wants Claude to hear the sentences meant for it.

Claude's voice mode, its spoken conversation feature, has two listening modes. In hands-free mode, Claude listens the whole time and Carlos can speak whenever a thought arrives, which suits his kitchen. In push-to-talk mode, Claude hears him only while he holds the button, and letting go sends what he said. Push-to-talk is offered in the iOS and Android apps, so it is there on his phone for the touchline.

He can also mute the mic during a voice conversation whenever he does not want Claude listening.